An operations director, not a lawyer, wants to respond to a regulator's inquiry, admits that no attorney has looked at it, and is unsure what to bring to one. The `comments` skill in the regulatory-legal plugin, in Anthropic's claude-for-legal repository, covers this case. When the user's role is Non-lawyer and there has been no attorney review, it offers a brief to take to the attorney. The brief has five parts: the rulemaking or inquiry, with its regulator, docket and deadline; what the proposed comment or response says and on what sections; open questions and what is unresolved; what could go wrong; and what to ask the attorney. Until he gives an explicit yes on attorney review, no "filing" decision is logged and no submission-ready draft is produced.